Work that continues over time can be kept together in Claude Desktop, along with the user's instructions and the folders Claude should read. A Claude for Government user opens that container and types a request there. The container is called a project, and keeping ongoing work in one place is its purpose.